**Subagents and cross-session messaging as alternatives to agent teams**

Subagents and cross-session messaging are two lighter Claude Code options to check before setting up an agent team, the experimental feature in which a lead session coordinates multiple teammate instances. Subagents do their work within a single session. Cross-session messaging lets Claude pass findings between separate sessions that you run yourself, and no team is formed. If either one does the job, a team isn't needed.